Before writing application code for a catering cost estimator, a developer wants to try a request from the terminal: Claude Sonnet 4.6, a fixed reasoning budget, a calculator function, and reasoning between calls. Escaping nested JSON in the shell is getting messy.

The `ant` CLI for the Claude API accepts the request body as YAML through a heredoc. Reasoning between tool calls is interleaved thinking; with manual extended thinking (`type: enabled` and `budget_tokens`) it needs a beta header, sent by using `beta:messages create` with the `--beta` flag. This header works on Claude Sonnet 4.6, where it is deprecated.

```bash
ant beta:messages create --beta interleaved-thinking-2025-05-14 <<'YAML'
model: claude-sonnet-4-6
max_tokens: 16000
thinking:
  type: enabled
  budget_tokens: 10000
tools:
  - name: calculator
    description: Perform arithmetic calculations.
    input_schema:
      type: object
      properties:
        expression:
          type: string
      required:
        - expression
messages:
  - role: user
    content: "What do 80 meals cost at $14 each?"
YAML
```